"I just want it to use the keg tracker every time," says a developer at a craft brewery. He named that tool in `tool_choice`, and the Claude API answered with an HTTP 400 `invalid_request_error`.

His tool is configured for programmatic tool calling, where code that Claude writes in a code execution container (tool version `code_execution_20260120` or later) invokes the tool. Its `allowed_callers` field, which lists who may invoke it, holds only the code execution version. `tool_choice` cannot force a programmatic call to a specific tool, and naming a tool whose `allowed_callers` lacks `"direct"` triggers this error.

Either of two edits clears it. He can take the tool out of `tool_choice` and let Claude call it from code. He can instead add `"direct"` to the tool's callers, which still does not force a call from code:

```json
"allowed_callers": ["direct", "code_execution_20260120"]
```